**Why not put the rubric in the system prompt and skip Outcomes?**

My agent's system prompt already lists every quality criterion and tells it to self-check. That's equivalent to an Outcome, right?

You can put the rubric there, and it helps the agent aim better, but it isn't equivalent. In Claude Managed Agents, Outcomes (beta) adds a separate grader agent that checks the writer agent's artifact. Without it, a writer that knows the criteria is still grading its own work.

Take the Claude Cookbook's cited research brief, whose writer defaults to `claude-sonnet-5-5`. A self-grading writer says it passed whenever it believes it did. It will not refetch a URL it already cited, or notice that the quote it remembers differs slightly from the page. To have those checks run independently, send the rubric in a `user.define_outcome` event.